During an on-call week, a site reliability engineer named Tobias gets reports that checkout pages are dragging. He is already working in Claude Code and suspects the database, which his team runs on PlanetScale. He wonders how much of the investigation he can do without leaving that tool.

With the PlanetScale plugin from the Claude marketplace, he can do several things from within Claude Code. He can browse his organizations, databases, branches and schema. He can run queries against his data. He can surface slow queries through PlanetScale Insights, and he can get organizational and account information. The plugin makes this possible by connecting Claude directly to PlanetScale through an authenticated MCP server.

For the checkout problem, the slow-query feature is the place to begin. After installing the plugin, Tobias can type "Find the slowest queries hitting my production database", an example prompt from the plugin's listing.